# What a contributor owes after submitting to claude-tag-plugins

The claude-tag-plugins project is a GitHub repository, owned and managed by Anthropic, PBC, whose plugins connect @claude to common SaaS services. Anthropic must have a signed Contributor License Agreement on file from each contributor. The text is the Individual Contributor License Agreement v2.2, kept in `CLA.md`. It uses "Contribution" for any original work of authorship, including modifications or additions to existing work, that a person intentionally submits for inclusion in, or documentation of, Anthropic's products.

Two kinds of obligation are largely lifted from the contributor by Section 6, "Support and Warranties." The first is support. A contributor is not expected to support a Contribution except as far as they wish to, and may do so for free, for a fee, or not at all.

The second is warranty. Contributions are provided on an "AS IS" basis, without warranties or conditions of any kind, whether express or implied. Four are named, without limiting the disclaimer to them: title, non-infringement, merchantability, and fitness for a particular purpose. The disclaimer has two exceptions. It gives way where applicable law requires otherwise, and where something different has been agreed to in writing.

One continuing duty does remain, in Section 8, "Notification." Elsewhere in the agreement the contributor makes representations, meaning statements of fact they vouch for, such as being legally entitled to grant the license (Section 4) and having created the Contribution themselves (Section 5). Under Section 8 the contributor agrees to notify Anthropic of any facts or circumstances they become aware of that would make those representations inaccurate in any respect.